Invite creation has a rate limit of its own in the Admin API: 1,200 requests per hour. It applies in place of the shared limit that the other endpoints draw on, which is 100 requests per minute for each organization. Listing Claude Enterprise members and reading groups, for example, count against that same shared limit. Requests beyond either limit return 429 Too Many Requests.